**Does sending the old beta header actually change anything in Files API responses, or is it harmless to leave in our PHP code?**

It changes how expiry is reported. Claude Files API requests that carry `files-api-2025-04-14` get `expiresAt` back only for files that have an expiry set. Through `$client->files` in the Anthropic PHP SDK with no beta header, a file that never expires reports `expiresAt` as `null`, which gives you one consistent way to read the property:

```php
echo $file->expiresAt?->format(DATE_ATOM), "\n";
```

In that line, `$file` is the object from `$client->files->upload()`. The Files API is out of beta, so the header is no longer needed, and this difference is a reason to drop it. The header-free path needs SDK 0.43.0 or later.